**Q: I'm new to running our platform's Claude integration, and I've been asked to reroute a customer away from Enterprise Frontier Safeguards. Is there anything I should do before flipping the switch?**

Two things come before the move. Start by checking for refusals. Routing a customer through the workspace without Enterprise Frontier Safeguards (EFS) doesn't guarantee that their requests succeed, because that workspace can also refuse them once the customer's approval ends. Review how Claude Platform handles serving customers without EFS.

Next, find out whether the customer holds their own bucket. If they do, ask them before you move their traffic. Once both are settled, you can send the requests through the workspace without EFS.